**Are any agent names off limits in Claude Managed Agents? I was going to call my code-review worker `anthropic.advisor` so it stands out in logs.**

Pick something else if the agent that lists it has an advisor enabled. Turning on the `advisor` member of the `multiagent` block (beta) reserves the name `anthropic.advisor`, and listing an agent literally named `anthropic.advisor` then returns a 400 error.

The platform uses the name itself. The advisor is a model the session's primary thread consults mid-turn, and each consultation runs as a platform-spawned thread called `anthropic.advisor`. The name shows up in `agent_name` on that thread's lifecycle events and in `from_agent_name` on the event that delivers the advice. A name like `code-reviewer` for your worker avoids the conflict.